A support-team developer has an inbox pipeline in which one faulty rule throws an exception and the whole mail sync aborts, leaving later messages unprocessed.

`ListenersManager.checkEvent(event, data)` in the email-agent demo of Anthropic's claude-agent-sdk-demos repository is written to prevent that. Listeners are TypeScript scripts with a `config` that names an event type and a `handler` that runs when it occurs. The method loops over the loaded listeners and skips any whose `config.event` differs from the event. For each match it creates a new context and awaits the handler:

```typescript
try {
  const context = this.createContext(listener.config);
  await listener.handler(data, context);
} catch (error) {
  console.error(`Listener ${id} failed:`, error);
}
```

Handlers run one after another, not in parallel. A thrown error is caught and logged, so the other listeners still run and the email sync does not fail. The sync calls it for each new message: `await this.listenersManager.checkEvent("email_received", email)`.